# Runbook: The Nightly Documentation Job on the Message Batches API

## What the job does

Each night the job asks Claude Sonnet 4.6 to write full reference manuals for internal codebases. Some manuals run past 128K tokens, which is the most that Claude Sonnet 4.6 can output on the synchronous Messages API. The job therefore uses the Message Batches API, where this model can produce up to 300K output tokens.

## Checks before every change

1. **Route.** Confirm that requests still go through the Message Batches API. The 300K ceiling applies to batches, and a synchronous call is bound by 128K.
2. **Header.** Confirm that the beta header `output-300k-2026-03-24` is sent. The larger output is a beta capability that depends on this header.
3. **Model.** Confirm that the configured model supports the larger limit. Apart from Claude Sonnet 4.6, the supported models are:
   - Sonnet: Claude Sonnet 5 and Claude Sonnet 5.5
   - Opus: Claude Opus 4.6, 4.7, 4.8, 5 and 5.5
   - Haiku: Claude Haiku 5.5

   Claude Sonnet 5.6, Claude Opus 5.6 and Claude Fable 5.2 do not appear in that list, so do not assume that a newer model keeps the 300K limit.

## What a run should cost

Batch requests are discounted 50% on input and on output. The base rates of Claude Sonnet 4.6 are $3 and $15 per million tokens (MTok), so batch work comes to $1.50 / MTok in and $7.50 / MTok out.

Take a night with ten manuals, each with 400K input tokens and 200K output tokens:

- Input: 4 MTok × $1.50 = $6
- Output: 2 MTok × $7.50 = $15
- Total: $21, where base rates would give $42 for the same token counts